A tool's permission check in Claude Code can fail after a hook has already acted, and the November 12, 2026 release, 2.1.323, changed the outcome for two such cases. A failure on rewritten input leads to a fresh request for permission, or to a refusal when no one is able to respond; this is the case for `PermissionRequest` hooks. A check that errors after an "allow" answer causes that answer to be disregarded, so the call is decided as though no hook had replied; this is the case for `PreToolUse` hooks.